To build the Canopy app, the agent in riv2025-long-horizon-coding-agent-demo (an archived Anthropic repository) is given both a specification and a head start. The complete specification it reads and implements sits at `prompts/canopy/BUILD_PLAN.md`, and the project's ONBOARDING.md calls it the "build plan". The head start is a React+Vite project, already configured, that the agent copies from `frontend-scaffold-template/`, known in the same guide as the "scaffold template".